**A 400 error after defining browser use in a system message**

If a Claude Messages API request fails with a 400 error after a system message defines the browser use or computer use tool in full, the cause is a restriction of the `inline-tools-2026-09-15` beta. Those two must live in `tools` and be added with a reference:

```json
{"type": "tool_addition", "tool": {"type": "tool_reference", "name": "..."}}
```

Other `tools` entries, including custom tools and Anthropic-defined client or server tools, can be supplied by value with settings like `defer_loading` and `cache_control`. They go in the `definition` field of a `tool_definition`.